**Why isn't 1568×882 the right target for Claude?**

*1920×1080 scaled to a 1,568 px edge is 1568×882. Arithmetic says so.*

That size meets the edge limit but costs 56 × 32 = 1,792 visual tokens, over the standard tier's 1,568. Claude picks the largest aspect-preserving size that satisfies both limits, which for a standard-resolution-tier model is 1456×819. Assuming 1568×882 puts every coordinate noticeably off target. Compute the size with the Python reference implementation, passing `max_edge=2576` and `max_tokens=4784` for high-resolution-tier models:

```python
import math


def count_image_tokens(width: int, height: int) -> int:
    return math.ceil(width / 28) * math.ceil(height / 28)


def resized_size(
    width: int,
    height: int,
    max_edge: int = 1568,
    max_tokens: int = 1568,
) -> tuple[int, int]:
    def fits(w: int, h: int) -> bool:
        return (
            math.ceil(w / 28) * 28 <= max_edge
            and math.ceil(h / 28) * 28 <= max_edge
            and count_image_tokens(w, h) <= max_tokens
        )

    if fits(width, height):
        return (width, height)
    if height > width:
        resized_h, resized_w = resized_size(height, width, max_edge, max_tokens)
        return (resized_w, resized_h)

    aspect_ratio = width / height
    lo, hi = 1, width
    while lo + 1 < hi:
        mid = (lo + hi) // 2
        if fits(mid, max(round(mid / aspect_ratio), 1)):
            lo = mid
        else:
            hi = mid
    return (lo, max(round(lo / aspect_ratio), 1))


resized_size(1920, 1080)  # (1456, 819)
```